A translation-memory tool for appliance manuals runs on the Claude API, and its developer is writing up cost-cutting options for his team lead. Switching models has the biggest estimate, and the lead assumes that it happens first.

The write-up should be a shortlist ranked by savings ceiling, the most each change could save, and labeled as such. Each number carries the profile evidence behind it, and the list states where it stops: changes whose ceiling is a small fraction of the bill, or would not repay validation, are left off. Rank does not decide the order of application. Free wins such as prompt caching, input hygiene and batch processing go first, because they lower cost without lowering output quality. Tradeoffs such as effort and model choice go last. The model switch therefore waits, and is applied only after the lead explicitly accepts its measured quality cost.